**Q: I'm new to this. My team uses Claude Code through Google Cloud's Agent Platform and I'd like to try Haiku 5.5. Is that possible, and what do I type?**

It is possible on Claude Code v2.1.293 or later. Name the model with the `--model` flag when you launch Claude Code from your shell:

```bash
claude --model claude-haiku-5-5
```

Here `claude-haiku-5-5` is the model ID for Haiku 5.5. If your installed Claude Code is older than v2.1.293, move to a newer version first. Agent Platform is the service that used to be called Vertex AI, and after launch you can run `/status` and read the `Model` line to see which model the session resolved to.